A maintainer of a language SDK for the Model Context Protocol (MCP) is planning next year's work. He needs a number: for how many months must his library keep speaking an older dated version of the whole specification? He opens SEP-2596, the feature lifecycle and deprecation policy created 2026-04-17, expecting to find it.

He won't find it there. SEP-2596 governs individual features inside a revision, such as a transport or a field value. How long Tier 1 SDKs must support an entire specification revision is a different question, and SEP-2596 does not answer it. It assigns that policy to an amendment of SEP-1730, the SDK tiering system, and says the amendment should be pursued alongside SEP-2596. The maintainer should follow SEP-1730 and its amendments for the revision support period.